**Why the toggle didn't stick**

Yesterday Hamid typed `/effort ultracode` in Claude Code and liked that Claude planned a workflow for each substantive task. Today a new session started without that behavior, and his settings file is unchanged.

That is expected. Claude Code reads the `ultracode` settings key but never writes it, so lasting use means adding `"ultracode": true` to a settings file himself. The other controls last one session:

* `/effort ultracode` turns ultracode on for the current session only.
* `/effort ultracode off` turns it off for one session when the key is `true`. This form requires Claude Code v2.1.284 or later.
* The `--effort ultracode` flag turns it on for one session, at `xhigh` effort.

Workflow planning still depends on dynamic workflows being enabled for him and on a model that supports `xhigh` effort.